The design for a craft-brewery label writer assumes that only its own "Disconnect" button can end a brewery's link to Claude billing, so the app updates its records solely when that button is pressed.

That assumption is wrong for Claude Platform OAuth linked billing, a beta feature. A connection, the record tying a customer's Claude organization to the user profile the app owner created, can be ended from both sides. On the brewery's side, a member with the Admin or Billing role can unlink the app. On the owner's side, the organization or its back end can unlink the customer.

To see which happened, call `GET /v1/user_profiles/{id}`. For a `disconnected` profile, `last_revoked_reason.type` is `revoked_by_admin` in the first case and `revoked_by_app_owner` in the second. These reasons are examples, and others may appear.